**Claude API latency change labeled "adds no cost." Same outputs guaranteed?**

No. That label describes dollars only: the change doesn't raise what you pay. Whether the model's answers stay the same is a separate question that the label leaves open, and this holds for caching, streaming and limits as much as for anything else.

Your project's eval, the test that scores answer quality, is what settles it. Run the current setup and the changed one in the same run, on the same tasks, and see whether quality held on your workload. If you have no eval, treat the change as a proposal and label any timing you collected "quality not checked".